**Q: I asked for `keepAlive: 60000` on an MCP task, but the status response says 30000. Is the server broken?**

That is allowed behavior. Under SEP-1686 (Tasks), the Model Context Protocol proposal created 2025-10-20, `keepAlive` is the time in milliseconds that results stay available after completion, and receivers (the parties executing the task) MAY override the duration you request. They MUST report the actual value in `tasks/get` responses, using `null` for unlimited, so rely on the returned number. After a task reaches `completed`, `failed` or `cancelled` and its `keepAlive` has elapsed, the receiver MAY delete the task and its results, so fetch them within that window. SEP-1686 is a historical record of the experimental tasks feature in the `2025-11-25` specification.